A Google identity token meant for Claude API Workload Identity Federation (WIF) should contain the service account's `email` claim and name the same audience that is registered with Anthropic. Both properties are determined when the Google Cloud workload asks the metadata server for the token:

```text
GET http://metadata.google.internal/computeMetadata/v1/instance/service-accounts/default/identity?audience=https://api.anthropic.com&format=full
Metadata-Flavor: Google
```

The registered value, here `https://api.anthropic.com`, goes in the `audience` parameter, and the email address is included because of `format=full`.